**Q: I'm new to this. If I build the contextual vector database from the Claude Cookbook and close my notebook, do I lose all the work?**

You don't. The Python `ContextualVectorDB` class in the Claude Cookbook contextual retrieval guide (September 13, 2024) writes its state to a pickle file through `save_db`. It stores the embeddings, the chunk metadata and the query cache (saved query embeddings), which it serializes to JSON first:

```python
data = {
    "embeddings": self.embeddings,
    "metadata": self.metadata,
    "query_cache": json.dumps(self.query_cache),
}
with open(self.db_path, "wb") as file:
    pickle.dump(data, file)
```

The `load_db` method reads all three back. If the pickle file isn't found, `load_db` raises a `ValueError`, and you must call `load_data` to create a new database.